**Our plan is to list Enterprise Frontier Safeguards as a feature for the people who buy our Claude-based product. Once we have EFS, that's our call to make, isn't it?**

That decision needs Anthropic's approval. Enterprise Frontier Safeguards (EFS), which is in beta, is limited to your organization's internal use. The exception is a company that Anthropic has approved to offer EFS to its customers, so having EFS for yourselves doesn't let you extend it to buyers.

If you're applying from a software vendor's link, note that approval through the vendor covers only your company's internal use, and the application has you confirm that.